# Worked Example: Tuning Delivery in the Claude Code Discord Plugin

Suppose a Discord bot, connected to Claude Code through the Discord plugin in Anthropic's claude-plugins-official repository, often sends answers longer than one Discord message can hold. The owner wants a receipt signal and tidier splits.

Configuration goes through `/discord:access set <key> <value>`, which accepts five keys: `ackReaction`, `replyToMode`, `textChunkLimit`, `chunkMode` and `mentionPatterns`. Running `/discord:access` with no arguments prints the current state instead: policy, allowlist, pending pairings and enabled channels.

First comes the receipt. `ackReaction` makes the bot react to an inbound message on arrival, as a "seen" acknowledgment:

```
/discord:access set ackReaction 🔨
```

A Unicode emoji works directly. A custom server emoji needs the full `<:name:id>` form, and the ID sits at the end of the URL obtained by right-clicking the emoji and copying its link. An empty string, as in `/discord:access set ackReaction ""`, turns the reaction off.

Next is the split itself. `textChunkLimit` is the threshold at which a reply is divided into chunks, and 2000 characters is the hard ceiling because Discord rejects longer messages. `chunkMode` picks where to cut: `length` cuts exactly at the limit, while `newline` prefers paragraph boundaries. This owner chooses paragraphs:

```
/discord:access set chunkMode newline
```

Last is threading. With `replyToMode` at its default, `first`, only the opening chunk is threaded under the inbound message. The value `all` threads every chunk, and `off` sends all of them standalone. To tie each piece to the question:

```
/discord:access set replyToMode all
```